**Is the Nextflow plugin in the Claude marketplace something Anthropic wrote itself? I noticed it has an Anthropic label on it.**

No, Seqera makes the Nextflow plugin. The label you noticed reads "Anthropic verified", and it appears on the plugin's listing in the Claude marketplace alongside the credit "Made by Seqera". So the listing names Seqera as the maker and carries Anthropic's verified mark.

As for what the plugin does, its listing describes five kinds of work on Nextflow pipelines: building them, migrating them, testing them, debugging them and running them. It names three things that this work is done with, which are Nextflow Platform, Wave and nf-core.